**Fountain's AI Recruiter and applicant preference**

AI Recruiter is one of the Claude-powered capabilities of Fountain, a frontline workforce management platform. Will Jensen, Fountain's Senior Director of Strategic Projects, said the company's reports show the majority of applicants opting to speak with AI Recruiter instead of a human. Anthropic's case study notes that the AI interface works at any hour with no time constraints, so applicants can complete screening at their own convenience.